IDC's sales team ran a tool built with Claude, according to Anthropic's October 28, 2026 article on IDC Research (IDC). The tool reads an export from the company's CRM, its customer relationship management system. In minutes, it tells each sales rep which of their deals have stalled and which are worth chasing.